**Design questions for an agent that reasons while using tools**

Where in the loop will Claude's reasoning show up? How does tool choice fit in? What about a change made while a turn is under way? An engineer planning a Claude API agent meets these questions in addition to the basic one of which blocks the application sends back. All of them fall under one topic on Claude Platform, thinking with tool use, which describes how Claude's thinking works in a tool loop.